# Decision guide: how wide should the last Claude API handler be?

The final handler in a chain decides which failures escape. Pick its width by what the code has to notice.

**If you need every error response, whatever its status,** use the general response handler of your Anthropic SDK:

- Go: `errors.As(err, &apierr)`, where `apierr` is a `*anthropic.Error`
- Java: `AnthropicServiceException`
- PHP: `APIStatusException`
- Ruby: `APIStatusError`
- Rust: `CallError::Api(error)`

This is also where a 402 billing error lands in Java, PHP and Ruby, which have no 402 class. Identify it with `statusCode()` in Java and `status` in PHP and Ruby.

**If you stream and need error events sent inside the stream,** the Java, PHP and Ruby classes above already include them. Go and Rust need a second check: `errors.As(stream.Err(), &apierr)` and `StreamError::Event(error)`. Java can isolate these events with `SseException`.

**If you also need connections that drop in mid-stream,** none of the response handlers is wide enough. Add `AnthropicIoException` in Java, `APIConnectionError` in Ruby or `StreamError::Connection(error)` in Rust. In Go, treat any other non-`nil` `err` as the signal. The PHP SDK offers no class for a drop: the HTTP client raises its own exception, or nothing is raised.

**If you want one Java handler for all of it,** choose `AnthropicException`. The three widths compare as follows:

| Java class | Stream error events | Error responses | Connection failures, client timeouts, drops |
| --- | --- | --- | --- |
| `SseException` | yes | no | no |
| `AnthropicServiceException` | yes | yes | no |
| `AnthropicException` | yes | yes | yes |